An inspector rejected a lot, but nobody could find the drawing that states the tolerance. He had Claude write it up anyway and wonders how the case will appear in the site's list. The list is the Quality Register, and the `ncr-writeup` skill of the Claude for Manufacturing plugin gives each nonconformance report (NCR) one row in it, keyed `<site>_<ncr_ref>`.

The row holds the status, a containment summary, the escape clock (the contractual deadline for notifying a customer who received suspect parts), the recurrence finding and whether the previous fix held. Its `status` follows these rules:

- `blocked` when no requirement could be located.
- `awaiting_approval` until the quality owner approves the NCR.
- `open` after that approval.

Since no requirement was located for the inspector's lot, his row reads `blocked`.